**Q: I shop online all the time and search works fine for me. What problem was J.Crew actually trying to fix by adding an AI stylist?**

J.Crew was targeting the way online shopping usually goes, which is one product at a time. Someone who finds a sweater they like still has to run another search for the pants, and for the shoes that go with it. J.Crew launched Style Advisor, its Claude-based AI stylist on JCrew.com, on November 12, 2026 to change that pattern. Style Advisor answers with complete outfits, and a customer who already has one item in mind can start from that piece and get suggestions for the pieces that finish the look.